Live text previews can be absent from a Claude Managed Agents stream because the turn never touched the thread that the connection is following. In a multiagent session every thread has its own event stream, and event deltas (a beta feature) from a child thread are never cross-posted to the session-level stream. To work out which thread did the work, list the session's threads by calling `GET /v1/sessions/{session_id}/threads`.